Fatima's team runs Claude Code on Amazon Bedrock in `us-east-1` and wants the lighter of its models served from `us-west-2`. She exported a region override for that model, and nothing changed.

The optional variable `ANTHROPIC_SMALL_FAST_MODEL_AWS_REGION` overrides the AWS region for Claude Code's small/fast model, and it applies to Bedrock and Mantle. On Bedrock it carries a condition: it has no effect unless `ANTHROPIC_DEFAULT_HAIKU_MODEL`, or the deprecated `ANTHROPIC_SMALL_FAST_MODEL`, is also set. Fatima had set neither one. The working pair in Bash or Zsh looks like this:

```bash
export ANTHROPIC_DEFAULT_HAIKU_MODEL='us.anthropic.claude-haiku-4-5-20251001-v1:0'
export ANTHROPIC_SMALL_FAST_MODEL_AWS_REGION=us-west-2
```

The first line pins the Haiku alias to a specific Amazon Bedrock model ID, here one with the `us.` cross-region inference profile prefix. With that pin present, the second line takes effect. Since `ANTHROPIC_SMALL_FAST_MODEL` is deprecated, she uses the Haiku variable.